Letting automation and bot accounts invoke Claude was one of the goals Anthropic set down on the path to `v1.0` of the Claude Code GitHub Action. The beta-era roadmap for the action recorded that goal under the name "Support triggering @claude from bot users". Of the eight items in its "Path to 1.0" list, this is one of two that are struck through.